Grouping or filtering usage and cost reports by parent organization reached the Anthropic TypeScript SDK on 2026-11-09, in version 1.7.0. Earlier, on 2026-10-23, the older reports had been labeled legacy when usage and cost reports by dimension were introduced. That earlier release was version 1.2.0, which is also the version that brought support for message threads.